A data engineer, Hana, juggles five Claude Code jobs that run without a terminal attached. She gives each one a memorable label, but she also copies every ID into a text file because she fears the labels will vanish if a job's process is restarted.

The text file is unnecessary for that purpose. A name set on a Claude Code background session with `/rename` or `Ctrl+R` is kept when the supervisor, the process that hosts background sessions, stops and restarts the session's process. Hana can still reach the session by the name she chose, using `claude --resume <name>`. For a session she named `nightly-etl`, the command is:

```bash
claude --resume nightly-etl
```

These sessions are the ones shown in agent view, opened with `claude agents`. Agent view is in research preview, so its interface and keyboard shortcuts may change.